**PDF reading and @-mention file handling in Claude Code**

PDF reading was added to Claude Code in version 1.0.58 on July 23, 2025. The @-mention feature for referring to files changed twice in the same month. Version 1.0.53 (July 18, 2025) updated @-mention file truncation from 100 lines to 2000 lines. Version 1.0.64 (July 30, 2025) added hidden files to file search and to @-mention suggestions.